**Worked example: calculating the Claude API credit for a Team plan**

Claude Team plans include monthly Claude API credits whose size depends on seats. Each Standard seat is worth $20 USD and each Premium seat $100 USD. The amounts are combined into one pooled balance with a ceiling of $500 USD per month. Nonprofit and Scientists discounted Team plans are calculated at identical rates.

**Starting point.** A team has three Standard seats and two Premium seats.

- Standard: 3 × $20 = $60
- Premium: 2 × $100 = $200
- Monthly credit: $260 USD

**Adding a seat.** Partway through the month the team adds a third Premium seat. Every monthly credit, the first one included, is based on the seats present at the start of that billing month. The current credit stays at $260 USD, and the next one rises to $360 USD.

**Reaching the cap.** With six Premium seats and no Standard seats, the multiplication gives $600, but the team receives $500 USD.

**Timing and leftovers.** The credit lands shortly after the plan payment is processed each billing cycle, or monthly if the plan is annual. If the team spends $200 of its $260, the other $60 expires when the cycle ends and isn't carried forward.

**Who spends it.** All covered usage in the linked Claude Console organization comes out of the pooled balance. If the team wants one project capped, it places that project in its own workspace and sets the workspace's spend limit.